# Thinking Modes and Knowledge Dates Across Claude Model Generations

Two properties separate Claude Opus 4.5 from the current Claude models in ways that a price table does not show: how thinking is controlled, and how recent the model's knowledge is.

Claude Opus 4.5 uses extended thinking, the manual mode of earlier models, which is set through `budget_tokens`. The current lineup uses adaptive thinking, where the model itself decides how much to think and the effort parameter steers that decision. For Claude Fable 5.2, Claude Opus 5.6 and Claude Sonnet 5.6, adaptive thinking is always on. Claude Haiku 5.5 is adaptive as well, without the always-on label.

Effort has a default on the Claude API that applies when a request leaves it unset. Claude Opus 4.5 and Claude Fable 5.2 both default to `high`. Claude Opus 5.6, Claude Sonnet 5.6 and Claude Haiku 5.5 default to `medium`. A request that omits effort thus runs at `high` on Opus 4.5 and at `medium` on Opus 5.6.

The second property is the reliable knowledge cutoff, defined as the date through which a model's knowledge is most extensive and reliable.

| Model | Reliable knowledge cutoff |
| :-- | :-- |
| Claude Opus 4.5 | May 2025 |
| Claude Fable 5.2 | June 2026 |
| Claude Haiku 5.5 | June 2026 |
| Claude Opus 5.6 | October 2026 |
| Claude Sonnet 5.6 | October 2026 |

This date is distinct from the training data cutoff. For Claude Opus 4.5 the training data cutoff is August 2025, three months after its reliable cutoff of May 2025.